The operations director of a regional food bank is considering pantry software built in another state and fears a long wait while it is fitted to local eligibility rules and reporting formats. Mid-Ohio Food Collective's experience with its FreshTrak platform speaks to that wait. According to Anthropic's case study, onboarding and training time fell by half after the team started building with Claude. The stated reason is that state-specific adaptation, which once took months of hand work, now takes days. Each state has its own regulations for federal food programs like TEFAP and CSFP, and the Food Collective's engineers and local program staff still review every rule Claude implements and sign off before anything ships. FreshTrak already served 22 food banks when the case study was written, and several new ones were onboarding.